**Changing an existing Workspace through the Claude API**

To modify a Workspace that already exists in an organization, send a `POST` request to that Workspace's path, with its ID as the final segment:

```
POST /v1/organizations/workspaces/{workspace_id}
```

The ID is passed as the string path parameter `workspace_id`. The request may also carry an `anthropic-version` header and an `anthropic-beta` header, and the reference marks each of them as optional. This operation is called Update Workspace, and it belongs to the beta organization API of the Claude API.